**How a tool stays loaded when tool search is on**

A tool that Claude should see in every request needs no special setting, even in an AI agent that has tool search turned on. Tool search lets Claude look up certain tools on demand, and it holds back only the definitions that a developer has marked for lookup. All unmarked definitions are read by Claude each time. The marker is the `defer_loading` field, and omitting it from a definition is enough to keep that tool loaded, without setting it to false.